A press stops mid-shift, and the maintenance planner has evidence scattered in three places: readings from the minutes before it quit, years of repair records with technicians' typed remarks, and a few pictures from the floor. She needs something that will look at all of it when working out what went wrong.

The breakdown-diagnosis skill in the Claude for Manufacturing plugin, listed on the claude.com marketplace, is meant for the moment a machine goes down. Its inputs include the sensor window before the failure, meaning the stretch of readings leading up to it. It also reads the asset's maintenance history, "including the free-text close-out notes technicians actually wrote," and photos of what the technicians can see.

All three of her piles are on that list, so with the plugin installed she can ask Claude to diagnose the breakdown from them.